**A proxy address that certificates and hosts entries depend on**

An IP address written into a listener certificate, or into the hosts entries of Claude Code runners, has to be known beforehand and stay the same afterward. In Kubernetes, deleting and recreating the object that owns the address can produce a new one. So when either place will carry the address, make that object first and don't replace it later. The object is the Service in front of the self-hosted Agent Proxy, which is in public beta.